A knitting pattern marketplace wants Claude to rewrite designers' terse instructions for beginners, many patterns at once. Its developer has to decide where the model name, the prompt and the output length go for each pattern, and reaches first for `MessageCreateParams`.

That is the wrong type here. With the Message Batches API in the Anthropic Rust SDK, each batched request takes a `BatchCreateRequestParams`. Its builder sets all three values:

```rust
let params = BatchCreateRequestParams::builder()
    .model("claude-opus-5-6")
    .messages([MessageParam::user(prompt)])
    .max_tokens(16000)
    .build();
```

`.model` names the Claude model, `.messages` holds the user prompt containing the pattern text, `.max_tokens` sets the token limit, and `.build()` finishes the value. The type is imported from `anthropic::types::messages::batches`. Each `params` value then goes into `BatchCreateRequest::builder().custom_id(id).params(params).build()`, with the pattern's identifier as `id`, before the requests are submitted.